**Can I make a file I upload to the Claude API go away by itself after a while? Ideally after ten minutes.**

You can set an expiry, but ten minutes is too short. The Upload File endpoint (`POST /v1/files`) has an optional form-data parameter, `expires_in_seconds`, which counts the seconds from upload until the file expires. The value must be at least 3600 (one hour) and at most 7776000 (ninety days), so 600 falls outside the allowed range. This request uses the minimum:

```bash
curl https://api.anthropic.com/v1/files \
    -H 'Content-Type: multipart/form-data' \
    -H 'anthropic-version: 2026-10-21' \
    -H "Authorization: Bearer $ANTHROPIC_API_KEY" \
    -F 'file=@/path/to/file' \
    -F 'expires_in_seconds=3600'
```

Choose the number carefully: once the file expires, its bytes become permanently unavailable.